Agent instructions at a real estate listings company live in two places in one GitHub repository: `skills/code-review/SKILL.md` at the top level, and a `.claude/skills` folder inside the maps package. The agent never starts with either, though it sometimes notices the maps one midway through work.

This matches how Claude Managed Agents (beta) discovers skills, the `SKILL.md` folders that give an agent domain expertise. The session-start scan covers only the `.claude/skills` directory at the repository root. `skills/code-review/SKILL.md` is outside `.claude`, so it isn't discovered. The `.claude/skills` directory in the package subdirectory isn't announced at session start, but its skills can still surface when the agent reads files under that subtree.

For skills the agent should know about from the beginning, the team moves each to `.claude/skills/<skill-name>/SKILL.md` at the root and starts a new session.